Claude Managed Agents, a beta feature of Claude Platform, provisions one container for each session, and that container serves as the agent's workspace. A session is one run of an agent. The work is split between two places. The agent loop runs on Anthropic's orchestration layer. The container is where the agent's tools execute, which covers bash commands, file operations and code. The loop itself does not run inside the session container.